Pairing an Opus model with a Sonnet model of the same 4.x version works at one number only. Sonnet has no current 4.7 or 4.8, because those versions are current just for Opus, under the aliases `claude-opus-4-7` and `claude-opus-4-8`. The match is at 4.6, where the Claude API offers `claude-opus-4-6` and `claude-sonnet-4-6`. Limits are identical across these four Active models, at 1M tokens of context and 128K tokens of output.